`tool_result` blocks, which carry a tool's output back to Claude, are built internally by the tool runner in the Claude API's C# SDK. This beta helper supplies no hook for altering a block once it has constructed it. As a consequence, modifying tool results before they are appended is not currently supported in C#, and that includes adding `cache_control` to enable prompt caching on a result.